**Q: I'm writing typed error handling for the Claude API's Compliance Settings. My understanding is that the `details` field on a `compliance_api_in_use` error contains the same error code again. Correct?**

That's correct. The `compliance_api_in_use` error carries a `details` field of type `ComplianceAPIInUseErrorDetails`, and that type is an object containing `error_code: "compliance_api_in_use"`. The value of `details` has this shape:

```json
{"error_code": "compliance_api_in_use"}
```

The code therefore appears both as the error's own `error_code` and inside `details`. This is the HTTP 400 error meaning that the Compliance API can't be disabled because the organization has a feature that requires it. The error message is what says which feature that is.